**Decisions to make before writing a federation rule**

Planning workload identity federation for an Anthropic organization means settling a short list of values: a label for the rule (`name`), the issuer whose tokens count (`issuer_id`), the conditions a token must meet (`match`), the identity it maps to (`target`), the workspace (`workspace_id`), the OAuth scope (`oauth_scope`, such as `"workspace:developer"`) and the token lifetime in seconds (`token_lifetime_seconds`, such as `600`). All seven are passed to one Claude Admin API method in the Python SDK, `client.beta.organization.federation.rules.create(...)`. An API key is rejected there; authenticate with an `org:admin` OAuth token.